A wine-cellar assistant stores tasting notes in a Claude Managed Agents memory store. After an upgrade, its browser screen ignores the chosen sort order and fails when asked for two levels of depth.

The cause is the `agent-memory-2026-07-22` beta header, added on July 2, 2026, which changed this call:

```
GET /v1/memory_stores/{memory_store_id}/memories
```

With the header, results come in a stable, server-defined order, and `order_by` and `order` are ignored, so custom sorting belongs in the app. `depth` accepts only `0`, `1`, or being omitted, and `2` returns a `400` error. `path_prefix` must end with `/` and matches whole path segments instead of a substring, so a folder filter is written `reds/`, not `red`.

Page cursors issued without the header aren't valid with it. The screen must discard saved cursors and restart from the first page.